**Subscription tools in Viberate music data**

Viberate music data, a plugin in the Claude marketplace on claude.com, includes four subscription tools in addition to its tools for artists, tracks and festivals:

```
buy_subscription
cancel_subscription
get_subscription_status
manage_subscription
```

They appear in the same list as the plugin's music industry data tools and account for four of its 23 entries. The listing shows their names without stating prices or plans.